**Two forms of admin access in the IP Allowlist API**

Admin access takes one of two forms in the beta IP Allowlist part of the Claude API, which handles an organization's list of IP ranges. One form is named for any address and the other for listed addresses only:

```
BetaIPAllowlistAdminAccessAnyAddress
BetaIPAllowlistAdminAccessListedAddressesOnly
```

The type that stands for either one of these two alternatives is called `BetaIPAllowlistAdminAccess`.